**My sidebar in the Code tab is full of old sessions whose PRs shipped weeks ago. Can finished ones get cleared away without me doing it by hand each time?**

Turn on auto-archive. In Claude Desktop, each Code tab conversation is a session, and with auto-archive enabled a session gets archived automatically when its pull request is merged or closed. A PR closed without merging triggers it just as a merged one does.

You'll find the option under **Settings > Code** or **Settings > Claude Code**. It's tied to the outcome of the session's pull request, which you can follow in the **Changes** card of the session details panel, where the PR is listed with its CI check status.